Several approvals in Claude Desktop on 3P have no expiry: those for folder access, the browser, and other built-in tools, plus the Claude tab's account-wide grants, **Always allow** and **Allow for all tasks**. An administrator who wants to act on the account-wide grants uses `mcpPersistentAlwaysAllowEnabled`, because the day limit in `mcpScheduledTaskApprovalLifetimeDays` doesn't cover them. Setting that day limit does change one thing, though. Scheduled runs then disregard **Allow for all tasks** approvals given for write tools of the built-in Microsoft 365 connector or for a plugin's own server.